Thinking titles pair with both thinking modes of the Claude Messages API, adaptive thinking and extended thinking, on Claude 4 and later models. The titles are beta status lines streamed while Claude thinks, and they require the `thinking-display-titles-2026-12-01` beta. In the Python SDK, the adaptive form is:

```python
thinking={"type": "adaptive", "display": "titles"}
```

Supported models include Claude Opus 5.6 (`claude-opus-5-6`), Sonnet 5.6 (`claude-sonnet-5-6`), Haiku 5.5 (`claude-haiku-5-5`), Fable 5.2 (`claude-fable-5-2`), Mythos 5.2 (`claude-mythos-5-2`) and `claude-mythos-preview`. Older supported models include `claude-opus-4-6`, `claude-sonnet-4-6`, `claude-opus-4-5-20251101` and `claude-haiku-4-5-20251001`.